**Code review: a Voyage AI retrieval function in Python**

A teammate submitted this function, which embeds a corpus and a query with Voyage AI's `voyage-4` model through the `voyageai` Python package and returns the closest document.

```python
import numpy as np
import voyageai

vo = voyageai.Client()

def search(documents, query):
    doc_embds = vo.embed(documents, model="voyage-4", input_type="document").embeddings
    query_embd = vo.embed([query], model="voyage-4", input_type="document").embeddings[0]
    similarities = np.dot(doc_embds, query_embd)
    return documents[np.argmax(similarities)]
```

**Change requested: the query's input type.** The `input_type` parameter tells Voyage AI whether a text is a document or a query. For retrieval, the corpus takes `"document"` and the search text takes `"query"`. Both calls above use `"document"`, so the second one should become:

```python
query_embd = vo.embed([query], model="voyage-4", input_type="query").embeddings[0]
```

**Approved: the result shapes.** `embed()` receives a list of strings, and its `embeddings` attribute is a list holding one vector per string. For `voyage-4`, a vector has 1024 floats by default. The query list has one item, so `[0]` selects the right vector.

**Approved: the similarity measure.** Another reviewer asked whether the function should compute cosine similarity by dividing by vector lengths. It does not need to, because Voyage AI embeddings already have length 1. Cosine similarity and the dot product therefore agree, and `np.dot` is sufficient.

**Approved: the selection.** `np.argmax` gives the index of the best score, and indexing `documents` with it completes the nearest neighbor search, which returns the document nearest the query in embedding space.